A `url_policy`, the function that checks each `navigate` address in the Anthropic Python SDK's browser toolset (`browser_toolset_20260801`), should refuse any address that contains whitespace or a control character. A browser drops those characters before it reads the scheme, and so does a `strip()` in your driver. Without the refusal, an address such as `" file:"` could pass the policy's scheme check. Put the test first in the policy body:

```py
import re
from anthropic.tools import ToolError

# first lines inside policy(_context, url)
if re.search(r"[\s\x00-\x1f\x7f]", url):
    raise ToolError("blocked: the address contains whitespace or a control character")
```